# Comparing the productivity plugin's commands

The productivity plugin from Anthropic's knowledge-work-plugins repository lists three commands: `/start`, `/update` and `/update --comprehensive`. They work on the user's task list and on the plugin's memory, which is its store of the people, projects and terms used in the user's workplace.

| Command | What it does |
|---|---|
| `/start` | Initializes tasks and memory, and opens the dashboard |
| `/update` | Triages stale items, checks memory for gaps, and syncs from external tools if applicable |
| `/update --comprehensive` | Deep scans email, calendar and chat, flags missed todos, and suggests new memories |

**`/start` sets things up.** In the README's getting-started example, running it creates TASKS.md, CLAUDE.md, the memory/ directory and dashboard.html. The dashboard then opens in the browser, and Claude asks about the user's role, team and current priorities in order to seed memory.

**`/update` maintains what exists.** Its three jobs are triaging items that have gone stale, looking for gaps in memory, and pulling from external tools. The syncing step happens only if applicable.

**`/update --comprehensive` searches the user's communications.** The `--comprehensive` flag turns the command into a deep scan across email, calendar and chat. The README presents it as a morning sync. In that example, Claude flags "Budget proposal review is due tomorrow — still open" and proposes recording a new person, Jamie Park, Design Lead, who was mentioned in 3 threads. It also updates stale tasks and fills memory gaps.

The two update forms differ in their handling of memory as the README's command table describes it: plain `/update` checks memory for gaps, while the comprehensive form suggests new memories to add.